**Changing how an HTTP API behaves**

Even a very small code edit can add to or change the behavior of an HTTP API that a service exposes. It might touch an endpoint, alter a request or response shape, or affect status codes, auth or limits. For changes like these, whatever their size, the Postman plugin in the Claude marketplace on claude.com directs the work to its component called `api-engineer`.